**Why default Kubernetes tokens can satisfy a Claude API federation rule**

Every pod in a Kubernetes cluster already has a projected token carrying the cluster's default audience. Such a token can match a Workload Identity Federation rule, the configuration that determines which tokens are exchangeable for Claude API access, even though nobody projected it for Anthropic. Combined with a `subject_prefix` of `system:serviceaccount:*`, this means tokens present in all pods qualify. Default-audience tokens match when the rule's `match` block lacks an `audience` matcher.